The `UserPromptSubmit` variant of `hookSpecificOutput` in the TypeScript Agent SDK accepts three optional fields: the strings `additionalContext` and `sessionTitle`, and the boolean `suppressOriginalPrompt`. The boolean works together with the top-level `decision` field of the hook's `SyncHookJSONOutput`. When `decision` is `"block"`, `suppressOriginalPrompt` leaves the original prompt out of the block message.

```typescript
const output: SyncHookJSONOutput = {
  decision: "block",
  hookSpecificOutput: {
    hookEventName: "UserPromptSubmit",
    suppressOriginalPrompt: true,
  },
};
```